After a weekend network change at a manufacturing plant, the purchasing staff cannot sign in to Microsoft from Claude. They all see "Couldn’t reach login.microsoftonline.com through your organization’s proxy".

This message comes from the local Microsoft 365 connector in Claude Desktop on 3P, which signs users in to Microsoft Entra from their own devices. It points at the proxy that the organization's `egressProxyPacUrl` script names for that host. The network engineer has four possibilities to check: the proxy is unreachable, it blocks the host, it requires a sign-in, or it presents a certificate that the connector doesn't trust. She can correct whichever problem applies at the proxy, or she can have the script bypass the proxy.